**`Remote file name has no length` while downloading Claude Desktop for Linux**

`Remote file name has no length` is the failure seen when the `curl` command that downloads the Claude Desktop `.deb` (Linux beta) gets no package path back from its lookup in Anthropic's repository index. Either the index couldn't be fetched, for example because the network blocks `downloads.claude.ai`, or no package exists for the machine's architecture. Confirm that `downloads.claude.ai` is reachable, then check the architecture, since only `amd64` and `arm64` packages are published:

```bash
dpkg --print-architecture
```